**Every developer gets `401` from the upstream**

If all Claude Code requests through an LLM gateway begin failing with a `401` that comes from the upstream, credentials have expired or are due for rotation. The gateway's provider credential needs a rotation schedule of its own. Developer keys follow another path, since they are rotated at the gateway. To let each developer's key change without pushing out new settings, distribute a key-fetching command through the `apiKeyHelper` setting.